**Q: What exactly is a memory store in Claude Managed Agents? I assumed the agent would need a special retrieval tool to query it.**

On the Claude API, no dedicated retrieval tool is involved. A memory store (a beta feature) is a set of text documents optimized for Claude and scoped to your workspace. Attach one to a session and it shows up as a mounted directory in that session's sandbox. The agent then opens and modifies those documents using the ordinary file tools it already applies to the rest of the filesystem.

Two setups differ. Self-hosted sandboxes get a synced copy in place of a live mount, and on Amazon Bedrock the agent uses memory tools run by the service, with no mounted directory.